Every Monday, Hannah, an analyst at a small agency, is asked how a client's ads are doing. A single total rarely satisfies the client, who wants the numbers split up. She wonders whether she can get those figures while working in Claude.

The Facebook Ads by Markifact plugin in the Claude marketplace includes reporting among its functions. Its listing says that Markifact's Facebook Ads MCP, which carries out the plugin's advertising tasks, "pulls Ads Manager reports with breakdowns." Ads Manager here is Meta Ads Manager, the tool for Facebook Ads that also covers Instagram ads. Breakdowns are the part Hannah cares about, since her client asks for more than one overall figure. Reporting is one of the three things the plugin is listed for, next to creating and managing Facebook Ads in Claude.